# Design Note: MCP Access for Employees Through the Company IdP

**Context.** Our employees use a growing number of Model Context Protocol (MCP) servers at work. The company already operates a centralized identity provider (IdP), which enforces policy across all of our applications, as is common in enterprise environments.

**Problem.** Asking each employee to authorize each MCP server individually has two costs. It creates friction, since the approval repeats for every server. It also bypasses the security controls that the IdP already applies elsewhere.

**Decision.** We will adopt Enterprise-Managed Authorization, an official MCP authorization extension. It centralizes access control in the enterprise identity provider, so employees access MCP servers through their organization's IdP.

**Rationale.** Our two goals match the two scenarios for which this extension is recommended:

1. Enterprise employees accessing MCP servers at work.
2. Organization-wide enforcement of MCP access policy.

**Alternative considered.** OAuth Client Credentials, the other authorization extension, is aimed at machine-to-machine cases such as background services. It addresses a different need from employee access.

**Constraint.** The extension requires explicit support from the MCP client and is never active by default. Support varies by client, so each client that employees use has to be checked before rollout.

**Implementation material.** The engineers building this will work from the `modelcontextprotocol/ext-auth` repository on GitHub, at https://github.com/modelcontextprotocol/ext-auth. It is the home of the official MCP authorization extensions and holds their source code, specifications and reference implementations.